**I always put `$$` in temp filenames to make them unique. That should work for my Claude Code status line cache too, right?**

Not here. A status line script in Claude Code is invoked again and again, and process-based identifiers take a new value on every invocation. That applies to `$$` in Bash, `os.getpid()` in Python and `process.pid` in Node.js.

With one of those in the filename, each run looks for a file under a different name than the previous run wrote, which defeats the cache: the slow git commands you wanted to avoid run anyway. Build the name from `session_id` in the script's JSON input instead, since that value holds steady for the whole session and is unique per session.